Where do an agent's skills end up on a self-hosted host, and where do its tools read and write files? For the `ant` CLI worker in Claude Managed Agents (beta), both use one directory. Unless you say otherwise it is `.`, the current directory. Any other location that you pick must exist before the worker starts. The flag that selects it is `--workdir`.